Keeping `high` effort after an upgrade away from Claude Opus 5 requires stating it in the request. A Go application that relied on that model's default of `high` gets `medium` once it calls Claude Sonnet 5.6, Claude Opus 5.6 or Claude Opus 5.5 through the Claude API. On those three models the level controls how deeply Claude thinks. The place to set it explicitly in the Anthropic Go SDK is `OutputConfig`, which holds `Effort`.